Priya is building a desktop assistant, and she keeps a hand-typed file of everything her team's Model Context Protocol (MCP) server can do. A colleague adds a new capability every few weeks, and her file falls behind.

The server can report this itself. In the MCP 2026-07-28 schema, `tools/list` is the method a client sends to request the list of tools the server has. A tool is something the server provides for the client to call. The request's type is named `ListToolsRequest`, and it travels from client to server as a JSON-RPC message with `"method": "tools/list"`.

Priya's assistant is the client, so it sends that request and reads the `tools` array in the result instead of her file. Running one of those tools takes a different method, `tools/call`.